Drilling takes several forms in the law-student plugin of Anthropic's Claude for Legal. A student preparing to be called on in class can have the professor's questions predicted and drilled with `/law-student:cold-call-prep`. Leitner-style flashcards, meaning cards reviewed by spaced repetition, are generated or drilled through `/law-student:flashcards`. For a question-and-answer exchange in which the student's answer gets pushback, the command is `/law-student:socratic-drill`.